Saving an agent's output to a local folder raises two questions: what to call the file, and which client fetches it. Name it by file ID, because `entry.filename()` returns whatever the agent or the uploader chose. As for the client, Java code lists a Managed Agents session's files with the Anthropic SDK's `client.beta().files()`, then switches to `client.files().download(entry.id())` for the content. Below, `page` is that listing and `outDir` is the destination directory.

```java
for (var entry : page.autoPager()) {
    if (!entry.downloadable().orElse(false)) continue;
    try (var download = client.files().download(entry.id())) {
        Files.copy(download.body(), outDir.resolve(entry.id()), StandardCopyOption.REPLACE_EXISTING);
    }
}
```